The `matter-close` skill in the litigation-legal plugin of Anthropic's claude-for-legal repository captures lessons when a matter ends: two or three sentences on what was done right, what was misjudged, and what intake should have flagged earlier. Those lessons have to come from the user. The skill tells Claude not to summarize lessons the user didn't say, and when the user skips the lessons section, Claude is to "leave it empty rather than invent."